**A conversation about ten microsites that came out the same**

Priya had generated ten event microsites with Claude Opus 4.6 through the Claude API, using no design instructions. She showed them to her colleague Tomas.

"The code works," she said, "but a jazz festival and a robotics fair should not share a layout."

Tomas said that Claude Opus 4.6, like Claude Opus 4.5, is strong at frontend design and builds complex, real-world web applications. Without guidance, though, models can default to generic patterns. "People call that look the 'AI slop' aesthetic," he said. He suggested Anthropic's sample system prompt in `<frontend_aesthetics>` tags and read out part of its list of things to avoid:

```text
- Overused font families (Inter, Roboto, Arial, system fonts)
- Predictable layouts and component patterns
- Cookie-cutter design that lacks context-specific character
```

Priya asked whether banning those fonts would simply produce a new favorite. Tomas said that the prompt anticipates this. It asks for fonts that are beautiful, unique and interesting, and it warns Claude that it still converges on common choices across generations, with Space Grotesk as the named case.

"What does it ask for in place of the template?" she said.

He answered that the prompt tells Claude to interpret creatively and to make unexpected choices that feel designed for the context. It also asks for variation between light and dark themes, different fonts and different aesthetics.

Priya mentioned that the events manager wanted to try ideas herself and does not call the API. Tomas pointed to Claude Design, which serves frontend design work outside the API. It provides a canvas and design tools where Claude generates designs and iterates on them interactively.